**True or false: five claims about Sign in with Claude**

**"A browser-only app should register as a public client."** False. The Claude Console lists browsers under **Public client**, yet an app that runs only in a browser has to add a back end (a server that you run) and choose a confidential client. The reason is that the token endpoint has no CORS support.

**"A mobile app with no server has no client authentication to configure."** True. Desktop, mobile, and CLI apps without a back end are public clients. They send no credential, so they skip that setup step.

**"A person's `sub` stays the same if we replace our OAuth app with a new one."** False. Every app receives its own user identifier (`sub`) for the same person, so a second app can produce a second account for someone you already know. Sign-in should stay on one production app for as long as the integration exists.

**"A broad Subject pattern is harmless, since only our back end sends tokens."** False. This setting applies when a confidential client authenticates with a signed JWT from its identity provider. The **Subject pattern** is what the token's `sub` claim must match, and **Advanced match options** offers claim conditions as another route. Any token from that identity provider that matches is accepted by `auth.claude.com`, so set the narrowest match that your back end permits.

**"The endpoints and parameters are final."** False. Signing in with Claude is a Beta Service, which means prerelease software offered under your agreement with Anthropic, such as the Commercial Terms of Service, together with the Service Specific Terms. During the beta, endpoints, parameters, and behavior can change, and it might not be suitable for production use.